**Nobody on my team runs `helm` directly; we ship everything with `kubectl apply`. Doesn't that mean the Helm checks for a Claude Enterprise MCP tunnel are off-limits?**

No. An MCP tunnel deployed with `kubectl apply`, Kustomize included, or with Argo CD is checked with the Helm instructions wherever your tool has no instructions of its own. The Helm diagnostics are `kubectl` commands such as this one:

```bash
kubectl -n mcp-tunnel get pods -l app.kubernetes.io/component=gateway
```

Unless a step says otherwise, the Helm commands assume `values.yaml` and the name `mcp-tunnel`. An install with a different name uses that name in place of `mcp-tunnel` throughout. If yours is a research preview tunnel, confirm that it's on release 3.0.0 or later first.